**Design note: limits of a PreToolUse file guard in Claude Code**

This note covers a guard that checks file access in Claude Code through PreToolUse, the hook event that runs before a tool call is processed. The guard matches `Read`, `Edit` and `Write`. Four points shape the design.

**File references in prompts.** When a prompt mentions a file with `@`, Claude Code by default places the contents into the prompt as it builds it. No tool call happens, and the `Read` matcher never fires. For paths that must not enter this way, the design adds a `Read` deny rule.

**Disabling insertion.** Setting `CLAUDE_CODE_DISABLE_FILE_MENTIONS=1` replaces insertion with the mentioned paths and a note telling Claude to read them with its file tools. The guard runs if Claude follows the note. Committing the variable to project settings would do nothing, since project and local settings are ignored for it. It belongs in the shell, user settings or managed settings, on Claude Code v2.1.299 or later.

**Changes from any writer.** A tool-name matcher is not the way to detect that a given file changed on disk. A FileChanged hook does that regardless of what wrote the file. It serves as a notification only, because it runs after the change and lacks decision control, so the write can't be blocked from there.

**Timeouts in the Agent SDK.** If the guard is written as an Agent SDK callback hook on `PreToolUse`, exceeding the timeout blocks the tool call. The check must finish inside its timeout, or permitted reads and edits will be blocked too.